After a week of refactoring a payments service, a backend developer notices how often he stopped to approve permission prompts in Claude Code. He has heard of auto mode, but he wants a number drawn from his own work before deciding whether to try it.

The `/insights` command can give him one. Claude Code 2.1.281 added an auto mode recommendation to `/insights`, and it estimates how many permission prompts auto mode could have handled in the user's recent sessions. He types this at the prompt:

```
/insights
```

The figure is an estimate, and it is based on his recent sessions, so it reflects the refactoring work he has just been doing. He can set it against the prompts he remembers answering and decide from there.